`/privacy-legal:matter-workspace` manages matter workspaces in the Claude for Legal `privacy-legal` plugin and is for multi-client private practice only. Its options are new, list, switch, close and none. A matter workspace isolates one client or matter from the others, so that context does not leak across them.

```
/privacy-legal:matter-workspace
```